The `Display` field of `ThinkingConfigAdaptiveParam` decides whether a Claude API response includes the text of Claude's reasoning. Display is omitted by default on Fable 5/5.1/5.2, Mythos 5/5.1/5.2, Opus 4.7+ and Sonnet 5+, so in the Anthropic Go SDK a `ThinkingBlock` from those models has an empty `Thinking` string unless the request opts in. Setting the field to `anthropic.ThinkingConfigAdaptiveDisplaySummarized` is the opt-in.

```go
adaptive := anthropic.ThinkingConfigAdaptiveParam{Display: anthropic.ThinkingConfigAdaptiveDisplaySummarized}
```